A matter marked heightened or clean-team in Anthropic's corporate-legal plugin (claude-for-legal repository) needs three things written down: the reason for that confidentiality level, the people who may see the matter's files, and whether cross-matter context is permissible for it even when the practice-wide `Cross-matter context:` flag, which controls reading across matter folders, is on. The matter-workspace skill reserves a place for these answers at the end of each `matter.md`, under the heading `## Notes on confidentiality`.